Armanino, a large US accounting firm, chose Claude on Amazon Bedrock to support its AI goals. Its existing infrastructure pointed toward that route. The firm had already built a modern serverless architecture on AWS, and Anthropic's customer case study describes Bedrock as a natural fit for deploying Armanino's AI applications for that reason.